**`VOYAGE_API_KEY`**

`VOYAGE_API_KEY` is the environment variable that carries the Voyage AI key in "Retrieval augmented generation," a Claude Cookbook guide published on July 2, 2024. That key authorizes the calls that generate embeddings for the guide's retrieval system. It is set in Python during setup, with a placeholder standing in for the real key:

```python
import os
os.environ["VOYAGE_API_KEY"] = "VOYAGE KEY HERE"
```

The key comes from Voyage AI and is separate from the Anthropic key, which the guide keeps in its own variable, `ANTHROPIC_API_KEY`.